# Briefing: the held-away alts check

**What it is.** The `/pre-meeting` skill in Anthropic's Claude for Financial Advisors plugin includes a lightweight check on alternative investments ("alts"). It adds one `source-extract` subagent read to the parallel data pull for each connected alts platform, for example CAIS, iCapital or Addepar, whose holdings the prep doc does not already read.

**Who is skipped.** A platform whose holdings the doc already reads gets no second read, since those holdings report its alts through lookthrough.

**Before concluding that none is connected.** Claude is told to search for each platform by its own name. A search for the CRM, the portfolio system or the custodian does not cover them.

**Timing.** Sometimes the need for the read depends on which system the advisor names as book of record. The read then waits, and goes out only if the answer leaves the platform's holdings unread.

**What it asks for.** No review window applies, because holdings are read as they stand. The schema has three fields:
1. how many alternative investment positions are held for the household
2. the platform's own total value for them, with the as-of date of each figure
3. upcoming capital calls, each with its amount and due date

**If it returns `NOTHING FOUND`.** As for any system, that is an answer, worded "Nothing found in [system] for [household] — searched [what the read reports it searched]". It never takes a "— pending" marker, which implies data is coming, or a candidate question, which implies someone else was found.

**If Claude must finish the read inline.** It first lists `${CLAUDE_PLUGIN_ROOT}/providers/`. Where a folder there is named for the system, Claude reads every file in it and follows it throughout the read.